After weeks of trimming her company's Claude API spend, platform lead Naomi worries that a teammate's innocent prompt edit will undo the savings without anyone noticing until the invoice arrives.

The number to watch is the prompt cache hit rate, which reflects how many tokens are read from the stored prefix compared with how many are written anew. Tracking it during and after cost optimization exposes changes that break the cache.

There are two ways to see it. The Claude Console shows the cache read/write token split. Alternatively, log two usage fields from each response, here with Anthropic's Python SDK, where `r` is the result of `client.messages.create`:

```python
print(r.usage.cache_read_input_tokens, r.usage.cache_creation_input_tokens)
```

Naomi can then watch the ratio herself. Reads that stay at zero while writes repeat suggest something dynamic, such as a timestamp, sits above a breakpoint.